**Q: I clicked "Always allow" so two of my Claude Code projects could message each other, and now I'd rather they didn't. How do I undo that?**

Use the project's settings. In Claude Code Projects (public beta), a project is one ongoing conversation where Claude coordinates related tasks, and Claude in one project can send messages to Claude in another of yours. To stop that, go to claude.ai/code or the desktop app, open **Project settings > General**, and turn off **Let this project and other projects message each other**.

Switching it off does two things. It stops the messages between projects, and it clears the **Always allow** choices for messages that the project had saved, including the one you clicked.